**Does pausing a deployment stop everything it does?**

*I've paused our scheduled deployment on Claude Managed Agents. Am I right that nothing can run now?*

Not quite. Pausing a deployment in Claude Managed Agents (beta) prevents new scheduled runs, but manual runs are still allowed. Archiving is the stronger option for the schedule: it ends it permanently.

Neither action touches work in flight. Sessions that were already running when you paused or archived the deployment carry on. To halt one of them, send it the `user.interrupt` event, which stops the model response. Pause when you only want to hold off scheduled runs, and archive when the schedule is finished for good.